**Q: How many API calls does it take to have Claude look something up online and answer? I budgeted for two, one to get the query and one to return results.**

One is enough. Web search is a server tool, so Claude runs the search on Anthropic's infrastructure and the cited results come back in the same Messages API response. With the Python SDK:

```python
client = anthropic.Anthropic()
response = client.messages.create(
    model="claude-opus-5-6",
    max_tokens=4096,
    tools=[{"type": "web_search_20260209", "name": "web_search"}],
    messages=[{"role": "user", "content": "What is the latest on the Mars rover?"}],
)
print(response.content)
```

The two-request pattern you planned for belongs to client tools, which your own application executes. Direct results have an exception when Claude calls the search in the same group of parallel tool calls as one of your client tools.